Postmortem assistant is an agent idea from the Agent SDK workshop (anthropics/agent-sdk-workshop): given an incident, the agent drafts the postmortem skeleton. Three tool categories from the workshop's existing library support it, namely `ops`, `knowledge` and `memory`. The sub-agents listed for it are `researcher` and `writer`, and it is one of ten ideas that call for no new tool.